When you develop a Claude Code mod by pointing `--plugin-dir` at its directory, as in `claude --plugin-dir ./first-mod`, the debug log line that reports it loading doesn't list it under the bare name. The name carries a suffix, so a mod called `first-mod` is written `first-mod@inline`. That suffix, added for mods loaded with `--plugin-dir`, is `@inline`.